Price markets on Polymarket and Kalshi are what one hourly forecast of Bitcoin's price is fitted to. A user who asks Claude about it can get the forecast itself, its history, and the source markets behind it. The forecast is Polywhaler's own, and it appears under Forecasts in the Polywhaler plugin listed in the Claude marketplace.